A technical lead named Owen is writing an internal checklist for engineers who build Model Context Protocol (MCP) servers. He found a proposal explaining how a server may hang up mid-request and let the client come back, and he wants to paste its rules into the checklist as requirements.

That document is SEP-1699, "Support SSE polling via server-side disconnect", created on 2025-10-22 for the Streamable HTTP transport and its server-sent event (SSE) streams. Its status is Final, which means it is kept as a historical record of the design as it was accepted. Changes made to the protocol after finalization do not appear in it. Owen should therefore base the checklist on the current MCP specification and its changelog, which hold the authoritative requirements, and cite SEP-1699 only to explain the accepted design.